An instructor who runs an evening coding course is preparing a handout on add-ons his students might connect to Claude. For each one he wants to write down exactly which tools it brings, spelled correctly, so that students recognize the names when they see them.

For the Stack Overflow plugin in the Claude marketplace, the answer is three tools. The listing names them as follows:

- `so_search`
- `get_content`
- `answers`

Two of the names contain an underscore, and `answers` is a single word; all three are lowercase. According to the listing, the plugin as a whole enables AI tools and agents to access trusted developer knowledge from Stack Overflow. The instructor can copy the three names, `so_search`, `get_content` and `answers`, into his handout and point students to the "Add to Claude" link on the plugin's marketplace page.